Tomasz administers tools at a company whose web code lives on GitHub and whose firmware lives on GitLab. He has just created a service-account token for Claude on the GitLab side and is about to make a matching bot user and token on GitHub.

The two providers connect to Claude Tag differently. GitLab access uses a service-account token rather than an installed app. GitHub access uses an installed app, the Claude GitHub App, which serves as Claude's own GitHub identity. For GitHub, Tomasz should open **Organization settings > Git providers** at `claude.ai/admin-settings/source-control`, click **Connect** beside the **GitHub** heading, and complete the authorization. To finish the link he must be both an owner of the GitHub organization and an Owner in the Claude organization.